**Disposal in the C# Zoom Video SDK samples**

`IDisposable` is the .NET interface through which an object exposes a `Dispose()` method for cleanup. The Zoom plugin's "UI Integration Guide for Zoom Video SDK Windows", in Anthropic's knowledge-work-plugins repository, finds it missing from `ZoomSDKInterop.cs` in both the WinForms and the WPF sample, and rates the gap medium severity in each.

The samples do clean up when their window closes. WinForms calls `LeaveSession` and `Cleanup` in `OnFormClosing`, and WPF makes the same two calls in `OnClosed`. The C++/CLI wrapper that both samples use to reach the native SDK is credited with a proper finalizer-plus-destructor pattern. What the interop class lacks is a disposal pattern of its own. The guide gives this one for WinForms and prescribes the same fix for WPF:

```csharp
// ZoomSDKInterop.cs
public class ZoomSDKInterop : IDisposable
{
    private bool _disposed = false;
    
    ~ZoomSDKInterop()
    {
        Dispose(false);
    }
    
    public void Dispose()
    {
        Dispose(true);
        GC.SuppressFinalize(this);
    }
    
    protected virtual void Dispose(bool disposing)
    {
        if (!_disposed)
        {
            if (disposing)
            {
                Cleanup();
            }
            _disposed = true;
        }
    }
}
```

There are two ways into the protected method. An explicit `Dispose()` passes `true` and then calls `GC.SuppressFinalize(this)`. The finalizer `~ZoomSDKInterop()` passes `false`. `Cleanup()` runs only on the first route, and only while `_disposed` is still false. Either route leaves the flag set to true.

One low-severity WinForms finding concerns the period after `Cleanup`: at lines 468-469, the guide recommends checking `_sdkManager != null` before events.